A release manager has watched test purchases succeed in his studio's web shop for a week, and launch is close. He asks what still separates the test setup from taking real money. The `production` skill in the Xsolla AI Toolkit, a plugin in the Claude marketplace, takes an Xsolla headless shop from sandbox to live production payments. The steps it covers include the licensing agreement, the tax interview, flipping sandbox flags and token mode, and deploying a public HTTPS storefront and webhooks. Two of those are business steps, the agreement and the interview, and two are technical, the sandbox switch and the deployment. The manager's launch checklist therefore needs both kinds of work, and `production` is the toolkit skill that spans them.